**Questions and answers: scripts, limits and defaults in Claude Code 2.1.94 to 2.1.98**

*How can events from a background script be followed?*
Claude Code 2.1.98 added a tool called Monitor, whose job is streaming events from background scripts.

*Can the number of script runs be capped?*
Yes. The environment variable `CLAUDE_CODE_SCRIPT_CAPS`, introduced in 2.1.98, limits script invocations per session.

*Are subprocesses isolated?*
Version 2.1.98 added subprocess sandboxing with PID namespace isolation. It applies on Linux, when `CLAUDE_CODE_SUBPROCESS_ENV_SCRUB` is set.

*Why did a command such as `timeout 5 mkdir out` run without a prompt in Accept Edits mode?*
In versions 2.1.97 and 2.1.98, Accept Edits mode was improved to auto-approve filesystem commands that carry a safe environment variable or a process wrapper as a prefix. Another example from the changelog is `LANG=C rm foo`.

*Which modes approve sandbox network access automatically?*
Auto mode and bypass-permissions mode began auto-approving sandbox network access prompts in version 2.1.97.

*What happened to the default effort level in 2.1.94?*
That release changed it from medium to high. The affected groups were API-key users, Bedrock, Vertex and Foundry users, and Team and Enterprise users.

*How is effort adjusted?*
The level is controlled with a slash command inside Claude Code:

```
/effort
```